Duplicate merging was automated at 99% accuracy in a pilot run by a company with a volume of more than 14 million service requests a year. The figure describes that single customer's pilot. Anthropic reports it in its case study on Zendesk, whose custom agents, built by customers for their own service work and running on Claude, performed the merging.